Launch Radar, a Managed Agent template in anthropics/claude-for-legal, relies on a trigger keyword list kept in the `launch-watcher` system prompt. The README calls the list opinionated; it includes COPPA, HIPAA, AI vendor names and more. Users are advised to delete categories that don't apply to their product, add domain-specific terms (FedRAMP, PCI, HITRUST, TCPA, biometrics, etc.), retune severity thresholds against their calibration table and re-deploy. If the product surface doesn't match the defaults and the list isn't retuned before the first run, the memo will miss the cases it was built to catch.